A staff engineer maintains hand-written code that coordinates several AI agents. It works in demos, but every new feature takes too long, and he is weighing a rewrite.

Caylent faced the same decision with Caylent Accelerate, its agentic delivery system for work such as database migrations on AWS. The first version ran on a homegrown harness, the custom orchestration code around the model. According to Anthropic's case study, that harness proved the concept but was brittle, hard to maintain and slow to extend.

The team rebuilt Accelerate on the Claude Agent SDK, a collection of tools that helps developers build agents on top of Claude Code. In doing so, Caylent adopted the same agent loop and tool infrastructure that powers Claude Code in place of its own harness. Each workflow now runs as a pipeline of stages assigned to specialized Claude agents.